Sam runs the on-call rotation for a university's course-registration system and distrusts any assistant that has only been shown to work on the examples it learned from. He wants evidence before its answers reach the people handling live outages.

Anthropic's On-Call Kit tests Claude's reliability in two ways. The first is the holdout: a past incident deliberately kept out of playbook drafting so it can serve as an unseen test in the Validate phase of setup. Because the playbooks were not drafted from it, replaying it checks them against a case they have not seen.

The second is the shadow period, a trial phase in which Claude posts diagnoses to a review channel while humans handle incidents as before. Sam's team keeps working the usual way, and Claude goes live only after its answers prove reliable.